**`claude agents --restricted`**

`--restricted` on `claude agents` starts every session you dispatch from agent view in restricted mode, as if each one had been launched with the top-level `--restricted` flag. Agent view is Claude Code's research-preview screen for background sessions, the conversations that keep running without a terminal attached. Using the flag here requires Claude Code v2.1.248 or later.

```bash
claude agents --restricted
```